**From the picture in Anthropic's changelog, it looks like Opus 5.5 fast mode is written one way in Python and another way for Microsoft Foundry. Am I reading that correctly?**

Yes. The illustration in Anthropic's changelog entry "Fast mode for Claude Opus 5.5 leaves research preview" shows two forms. A Python code card sets this on Claude Opus 5.5:

```python
speed="fast"
```

A Microsoft Foundry JSON request body uses this identifier:

```
claude-opus-5-5-fast
```

The two examples match the two parts of the announcement. API users can now use fast mode with Claude Opus 5.5 without requesting access, and Opus 5.5 fast mode also reaches Claude in Microsoft Foundry, for deployments hosted on Azure.